# Worked example: moving memory to Claude on a Pro plan with legacy memory

Dana is a developer who has used another AI service and now has a Claude Pro plan. She sees Memory in Settings > Capabilities, which means her account uses Claude's legacy memory experience. She works on the web, and the import takes her three steps.

She begins with the export. In her old service she sends Anthropic's recommended prompt, which asks for every stored memory and all context learned from past conversations. She could have customized the prompt to exclude sensitive information, but she sends it as written. Because the service can generate files, she also asks for the memory as a Markdown file to keep for her records.

Next she opens Claude's import flow. Last, she pastes the exported text into the text box and clicks "Add to memory."

On the legacy experience the updated memory appears within 24 hours of a completed import. Dana checks the result with the "See what Claude learned about you" button, which starts a fresh conversation with this prompt:

```
I updated my memory. What did you learn about me?
```

Suppose the answer lists her projects and frameworks but leaves out her hobbies. That outcome matches how the feature is designed: Claude's memory concentrates on work-related topics to support collaboration, and it may not retain imported personal details that have nothing to do with work.